The checklist that a car-wash franchise's IT lead drafted says "redeploy, then see if the certificate complains." The company brings its own TLS certificate for the link between Claude Enterprise and its membership system, and the address in the config turned out to be wrong.

The checklist is backwards. For a Claude Enterprise MCP tunnel install with your own server certificate, setup doesn't run, and a corrected domain or ID is deployed in this order:

1. Check the certificate against the correct domain.
2. If a check fails, renew the server certificate for that domain.
3. On Docker Compose, correct `.env` on each added host (a host added from the first one) with a wrong value. For a new ID, also store a connect token there.
4. Apply the change in the cluster or, on Docker Compose, on each host whose `.env` or token changed, one at a time.

Finish by testing with a tool call.